**Q: My company may move from the Claude API to a cloud provider. Is the fixed thinking budget feature only on Anthropic's own API, or experimental elsewhere?**

It isn't limited to the Claude API. Extended thinking, the mode with thinking type `"enabled"` and a fixed `budget_tokens`, is stable on the Claude API, Amazon Bedrock, Amazon Bedrock (`bedrock-runtime`), Claude Platform on AWS, Claude Models on Google Cloud in both the Anthropic managed and Google managed forms, and Microsoft Foundry. Stable availability doesn't change its status as a deprecated setting, though. It also depends on the model: Claude Opus 4.5 and Claude Haiku 4.5 rely on it, while Claude Opus 4.6 and Claude Sonnet 4.6 offer adaptive thinking as well.